**Which product a "Yes" describes**

Fast mode, requested with `speed: "fast"` on `/v1/messages`, is rated "Yes" for both zero data retention (ZDR) and HIPAA readiness. That result is a statement about the Messages API and says nothing about eligibility in Claude Managed Agents. The same holds for every row around it, even though the rows list features related to both products, some offered in just one. This Messages API scope defines the platform features eligibility table.